**An error for an unknown permission mode**

Passing a permission mode that the Claude Agent SDK for TypeScript does not recognize produced no complaint before release 0.3.214, because the value was silently adopted. That release replaced the silent adoption with an error. The value `'manual'`, an alias for `'default'`, does not trigger it, since 0.3.214 made every ingress accept the alias. The rejection comes from `set_permission_mode`.